**Q: I'd love to nudge regulars who haven't come in for ages, but I'm nervous. Does the MakeBox salon plugin just fire off messages to them on its own?**

No, nothing goes out before it is approved. The relevant part of Beauty Salon CRM by MakeBox, a Claude marketplace plugin, is `bring-clients-back`. It finds two groups of salon clients: those who are due for their next visit and those who have not been in for a long time. For each one it writes a short message, and that message is sent only after approval. A salon would use it when asking, for example, who is due for an appointment.